A university help-desk technician, Tomás, is writing a Zoom Team Chat bot that answers student questions. Some students will type a slash command, and others will message the bot privately. He wonders whether those arrive at his server as two different kinds of notice.

They arrive as one. According to the Team Chat webhook guide in the partner-built Zoom plugin, found in Anthropic's knowledge-work-plugins repository, the `bot_notification` event fires in both cases: when a user sends a message to the bot via a slash command, and when a user sends the bot a direct message. The guide gives its uses as processing commands, integrating an LLM (large language model) and sending responses. Tomás can therefore route both kinds of student message through a single branch of his webhook handler:

```javascript
case 'bot_notification':
  return handleBotNotification(payload, res);
```